The `effort` field under `output_config` is the depth control for thinking on Claude Opus 5.6, Claude Sonnet 5.6 and Claude Opus 5.5. These models always think and answer a thinking budget or `{ type: "disabled" }` with a 400, so Claude API requests adjust `output_config.effort` in their place. Left unset, it is `medium` on all three. Claude Opus 5 has a different default, `high`.